Puffery, factual, comparative, implied and absolute are the five types in the claims taxonomy that Anthropic's claude-for-legal Product Counsel Plugin applies to marketing copy. A team that wants its copy reviewed under that taxonomy before shipping supplies the text to the marketing-claims-review skill, whose command takes the copy in place of the bracketed placeholder:

```
/product-legal:marketing-claims-review [copy]
```